**Why the federated identity must not mint credentials**

If Claude Tag's federated identity could create tokens or keys in Google Cloud, Claude could end up holding a Google credential that is valid outside Claude. Admins who choose the connection form with no service account therefore withhold every credential-minting permission from that identity. A deliberate exception exists only in the form with a service account, which grants a single permission of this kind on a single service account. Permissions to look for include `iam.serviceAccounts.getAccessToken`, `iam.serviceAccounts.signJwt`, and the ability to create service account keys.